On her first day, Sofia cloned her new team's repository. The onboarding notes promised that Claude Code could query the staging database, yet `claude mcp list` showed this next to the database entry:

```
⏸ Pending approval (run `claude` here and approve when asked)
```

The status marks a project-scoped MCP (Model Context Protocol) server, one defined in the project's `.mcp.json` file, that Sofia hasn't approved yet. It reports a configuration decision and is not the result of a failed connection. `claude mcp get <name>` prints the same status without connecting to the server.

To fix it, she opens her terminal in the project folder and starts Claude Code there:

```bash
claude
```

When Claude Code asks about the server, she approves it. Because connecting a server gives Claude Code access to outside systems, she first verifies that she trusts it.